**Comparison: Sage and Sage Next at the Epilepsy Foundation**

Sage is the public, Claude-powered AI epilepsy assistant of the Epilepsy Foundation, a nonprofit serving people with epilepsy across the United States with a mission to ensure that no one faces epilepsy alone. It draws its answers only from the Foundation's medically reviewed content and tells a person when it has no answer instead of guessing. Sage Next is the next iteration, as described to Anthropic by David-Alexandre Jost, the Foundation's Chief Technology and Innovations Officer.

| | Sage, at the time of the interview | Sage Next, as Jost described it |
|---|---|---|
| Identity | Sessions were anonymous. | It adds authentication. |
| Memory | Every session started fresh. | It adds long-term memory. |
| Earlier conversations | Sage could not hold onto their details. | It can bring something shared weeks ago into a later conversation. |

Jost gave one further example of what Sage Next can do: flag a medication risk that someone might have forgotten to raise with their neurologist.

The reason for the change came from the Foundation's weekly analysis of conversations. According to Jost, many power users treat Sage as a diary and want it to remember. He tied this to the cognitive challenges that a lot of people in the community live with, which can make a conversation from a few days earlier hard to recall. This insight, he said, was driving the next version.

On sensitive health information in general, Jost credited governance for the Foundation's ability to keep widening what AI touches. The Foundation built on AWS and created an environment that can comply with HIPAA and other requirements. It decides there which personal or health information is shared and which is not, how it is stored, and whether developers or researchers can access it.